**The end date arrives and `failed` turns into `not_attested`**

A control was attested as Failed, its `review_date` (the end date, read in UTC) has come, and the Compliance API's Security posture endpoint now reports `not_attested` with a `null` `attestation`. That departure from `failed`, on or after the end date, is the moment to act, once. The verdict is still Expected, as it is for `failed` or any status the automatic check gives. The daily check has nothing to compare for a newest `attested`, `changed`, or `renewed` activity with `control_failed`.